An on-call technician at a logistics company opens an alarm in Grafana to adjust it and finds that the interface refuses to let her change anything. A colleague had created the alarm with a script the week before. The grafana-api skill's reference in `anthropics/claude-tag-plugins` explains the cause under the name provenance: resources created through Grafana's provisioning API (the routes under `/api/v1/provisioning/`) are flagged as provisioned, and the Grafana UI refuses to edit them.

The remedy is a request header. When humans should be able to edit the result in the UI, the script sends `X-Disable-Provenance: true` on its provisioning POST or PUT:

```
POST /api/v1/provisioning/alert-rules
Authorization: Bearer ${GRAFANA_TOKEN}
Content-Type: application/json
X-Disable-Provenance: true
```

The same header applies to an update with `PUT /api/v1/provisioning/alert-rules/{uid}`.